**Five dollars max per agent run, Python. What do I pass?**

Include a `budget` when you create the Claude Managed Agents (beta) session. The `amount` counts US cents and is written as a string, so $5 is `"500"`:

```python
session = client.beta.sessions.create(
    agent=agent.id,
    environment_id=environment.id,
    budget={
        "type": "limit",
        "max_list_cost": {"amount": "500", "currency": "USD"},
    },
)
```

Passing `"5"` would cap the session at five cents. The cap is measured against list cost, meaning the session's consumption priced at public list rates. Once that total reaches the cap, the platform stops issuing new model requests. A request already in flight still completes, so the final figure can land a fraction past $5.